**We run Claude Code's self-hosted Agent Proxy in GKE and never configured a Google identity for it. What is it acting as?**

It may be acting as the node's service account. On a Google Cloud VM or in GKE, as long as the `GOOGLE_APPLICATION_CREDENTIALS` environment variable isn't set, the self-hosted Agent Proxy takes its identity from the metadata server. That identity is the VM's attached service account or, with Workload Identity, the identity of the Kubernetes service account.

In GKE without Workload Identity, the proxy can fall back on the service account of the node. Set up Workload Identity for the proxy's Kubernetes service account to avoid that. This matters when the secrets file reads Google Cloud Secret Manager or adds Google Cloud tokens to sessions' requests.